Brex grew its enterprise revenue 80% in the past year and was serving over 200 public companies, Anthropic's case study on the company reported. Given that growth, the fit between the Amazon Web Services (AWS) environment and Brex's enterprise security requirements was a key consideration, the study said. Brex deploys Claude in Amazon Bedrock within that environment.